**The thinking Claude Sonnet 5.5 sent back was only a few sentences, so it barely used any thinking tokens, right?**

The returned text can't tell you that. With `"display": "summarized"`, Claude Sonnet 5.5 returns only a summary of its thinking, but `response.usage.output_tokens` counts the full thinking plus the final answer. A short summary can sit on top of far more thinking. In one Claude Cookbook run at effort `"xhigh"`, the summary was 457 characters long while `output_tokens` was 1595, of which roughly 1077 were estimated to have gone to thinking. To track usage with the Anthropic Python SDK, read the usage field on the response from `client.messages.create(...)` instead of measuring the summary:

```python
print(response.usage.output_tokens)  # full thinking + final answer
```